**Rust finds no toolchain in the sandbox**

An embedded-systems programmer runs `cargo` in a sandbox on Windows and it finds no toolchain. He keeps his Rust installation outside his user profile and has set his own variable for it.

In the Anthropic Sandbox Runtime's Windows alpha, `windowsProfileReadEnv` returns variables that point sandboxed tools at the user's setup. Two of them name directories rather than files: `RUSTUP_HOME` (the user's own setting, else `%USERPROFILE%\.rustup`) and `CARGO_HOME` (the user's own setting, else `%USERPROFILE%\.cargo`). Each is returned only when the directory exists and the profile read grant, which opens listed profile directories to sandboxed commands, reaches it.

His location lies outside the profile, so it is not offered, and the default is not offered in its place. Without `RUSTUP_HOME`, rustup's shims find no toolchain, which explains the failure.